**Got a sample scheduled task for daily call prep in Claude?**

This one for sellers runs as a Claude scheduled task on weekdays at 7:30 AM:

```text
Write a brief for each meeting on my calendar today with anyone outside my company. Say who is attending, how our last email thread ended, and which opportunities are open in Salesforce, and name the source of each point. Put the briefs in one doc. Don't send or schedule anything.
```

It draws on your connected calendar, email and Salesforce, covers only meetings with outside attendees, and gathers all briefs in a single doc. The last sentence tells Claude not to send or schedule anything. Check a point against its named source before using it on a call.